A developer at a property-management firm builds a report on which in-house add-ons staff actually use. The counts look low, the firm's own integrations have no names, and its custom skills show filler labels. He considers pulling the numbers programmatically to get around the dashboard.

The API route gives the same result. With a customer-managed encryption key (CMEK) on Claude Enterprise, admin analytics for skills and connectors change in both the claude.ai analytics dashboard and the Claude Enterprise Analytics API. Usage in chat is left out, including chat in the unified Claude experience, which combines chat and Cowork. Names of custom connectors are hidden. Custom skills and custom plugins have their names swapped for a placeholder.

His report should say that chat usage is excluded from its counts, and it shouldn't group or join rows on custom connector, skill or plugin names.